**I remember the Claude Code GitHub Action roadmap promising that GPG signing would stay on by default, with an opt-out for people who dislike it. Is that accurate?**

The opt-out part is right, but the default is not. The beta-era roadmap to `v1.0` in anthropics/claude-code-action listed "Ability to disable commit signing", an option to turn off GPG signing for environments where it is not required. With signing off, Claude would be able to use normal `git` bash commands for committing. On the default, the roadmap leaned the other way from what you remember: "This will likely become the default behavior once added." The word "likely" makes that an expectation about a planned feature and not a commitment.